**Thread lifecycle events in Claude Managed Agents**

The thread lifecycle events of Claude Managed Agents (beta) report on the session threads of a multiagent session, and they appear on the primary thread, the session-level stream at `/v1/sessions/{session_id}/events/stream`. There are four:

- `session.thread_created` announces a new thread and includes `session_thread_id` and `agent_name`.
- `session.thread_status_running` says the thread started activity.
- `session.thread_status_idle` says the thread's agent is awaiting input and includes a `stop_reason` explaining why it stopped.
- `session.thread_status_terminated` says the thread terminated and takes no more input.